**I thought progress updates were exclusive to the first-party Claude API. We're porting to AWS, so do we lose them?**

You keep them. Progress updates, the short notes that Claude writes between tool calls, are in beta on Amazon Bedrock, Amazon Bedrock (bedrock-runtime) and Claude Platform on AWS. Beyond AWS, the beta covers the Claude API, Microsoft Foundry, and Claude Models on Google Cloud in both its Anthropic managed and Google managed forms.

One platform has a placement rule to watch during the port. On Amazon Bedrock (bedrock-runtime), the beta goes in the request body, inside the `anthropic_beta` array:

```json
"anthropic_beta": ["thinking-display-updates-2026-08-18"]
```

Set `thinking.display` to `"updates"` as well, and include the beta with each request.